One step in preparing an Azure Key Vault for Claude's customer-managed encryption keys (CMEK) is permanent: once purge protection is on, it can't be disabled. CMEK requires it, so a vault that shows `false` or `null` for `properties.enablePurgeProtection` needs it switched on before you continue. The vault must also use RBAC authorization, which `az keyvault show` confirms with a value of `true` in `properties.enableRbacAuthorization`.